A data-pipeline monitoring agent on Claude Sonnet 5.6 lets the Claude API summarize its history when tokens reach a threshold. The developer wants to know how much stored content must still match afterward, especially since a long database export was running when the summary appeared.

The prefix check normally compares `system`, `tools`, and every earlier message with what preceded each returned thinking block. After a threshold compaction block, its scope narrows: the API compares only the messages from that block onward, together with `system` and `tools`. Async tools add two items. The API also compares each tool call that was still running at the compaction block, and that call's last result before the block. For this agent, the system prompt, tool definitions, and messages from the block on must stay unchanged, as must the running export call and its last earlier result.